**Why some assistant turns are lists and others are strings**

Inspecting the saved history of Anthropic's Python support chatbot after a quote shows assistant entries of different types. A list of blocks marks the turn where Claude asked for a tool, kept whole from the Claude API response. A string marks an answer for the customer, copied from the response's first text block. The Streamlit interface uses the difference to skip tool blocks when displaying the chat:

```python
for message in st.session_state.messages[2:]:
    # ignore tool use blocks
    if isinstance(message["content"], str):
        with st.chat_message(message["role"]):
            st.markdown(message["content"])
```

The list is `response_message.content`, and the string is `response_text`.